# EVENT_UPDATE on the Zoom RTMS signaling WebSocket

EVENT_UPDATE is `msg_type` 6 on the Zoom RTMS signaling WebSocket, next to STREAM_STATE_UPDATE (8) and SESSION_STATE_UPDATE (9). Inside an EVENT_UPDATE, an event type identifies what happened: 2 is ACTIVE_SPEAKER_CHANGE, 3 PARTICIPANT_JOIN, 4 PARTICIPANT_LEAVE, 5 SHARING_START, 6 SHARING_STOP, 8 PARTICIPANT_VIDEO_ON and 9 PARTICIPANT_VIDEO_OFF. The Zoom plugin's manual WebSocket example in anthropics/knowledge-work-plugins reads the type this way:

```javascript
const eventType = msg.event?.event_type ?? msg.event_type;
```